A florist who runs two shops has been asking Claude questions about her accounting records for months, and a fellow shop owner tells her that the link she uses is being retired. She wants to know whether she will lose access to her books in Claude.

She can keep using QuickBooks in Claude by switching tools. The Claude changelog entry of December 7, 2026, titled "Bringing QuickBooks Financial Platform into Claude", announced a new Intuit QuickBooks plugin. That plugin replaces the older Intuit QuickBooks connector, which is the link she has been using, as the connector retires. The reason to act is the deadline in the same entry: the older connector stops working in January 2027. To make the change, she adds the new plugin from Plugins in Claude and connects her Intuit account.